**Briefing: the "Agents that remember" workshop**

"Agents that remember — Memory stores and Dreaming" is Workshop W3 from Code with Claude 2026, one of the workshops run by Anthropic. It is planned for 45 minutes, and its materials live in the `agents-that-remember` folder of the anthropics/cwc-workshops repository on GitHub. The folder is sample code. It is not maintained, and it does not accept contributions.

The workshop's tagline is "Goldfish to colleague in 45 minutes," and its arc has three stages:

1. **Problem:** an amnesiac agent.
2. **CMA Memory:** a live store.
3. **Dreaming:** consolidating past transcripts.

The first stage rests on a point the workshop makes about Managed Agents: sessions are isolated by design. When no memory store is attached, every session is a silo, and whatever a user tells the agent in one session is gone in the next. The workshop calls this starting condition the "goldfish" baseline.

Participants begin with a Managed Agent that is visibly amnesiac across sessions and then add memory primitives one at a time. The first is a memory store, which supplies persistence from one session to another. The second is the Dreaming Service, which lets the agent improve from its own transcripts. The workshop's stated aim is that participants leave knowing exactly which lever to reach for when their own agent forgets.